**Getting a museum's cataloging conventions out of one curator's head**

A regional museum catalogs objects by its own conventions for dating, materials and provenance notes. These exist in a binder and in one curator's memory. A developer wants Claude to follow them when drafting catalog entries.

Custom Skills are made for this. They are Agent Skills that a team writes itself to package domain expertise and organizational knowledge. The developer writes the conventions as instructions in a `SKILL.md` file and can bundle sample entries as reference material.

There are three routes for a custom Skill:

- Create it in Claude Code.
- Upload it through the Skills API.
- Add it in claude.ai settings.

For the museum's own cataloging application, the developer uploads through the Skills API. A curator who works in claude.ai adds the Skill in settings. The Agent Skills Cookbook teaches how to create custom Skills.